**Getting skills onto disk without a download script**

A wedding-stationery shop has a layout agent with several skills, running on Claude Managed Agents (beta, header `managed-agents-2026-04-01`) in a self-hosted environment. Its Python code claims work itself and uses `client.beta.sessions.events.tool_runner()`, which runs tool calls for one session. A shell script fetches the skills first, and the tool list is still missing.

`AgentToolContext`, the execution context for tool calls, can download the session's skills, and the toolset function turns it into a tool list. With `client` as the SDK client and `work` as the claimed item:

```python
from anthropic.lib.tools.agent_toolset import (
    AgentToolContext,
    beta_agent_toolset_20260401,
)

async with AgentToolContext(
    workdir="/workspace", client=client, session_id=work.data.id
) as env:
    tools = beta_agent_toolset_20260401(env)
```

Because `workdir` is `/workspace`, each skill lands in `/workspace/skills/<name>/`. Hand `tools` to the tool runner as its `tools` argument.